**A plugin's `.mcp.json` and `hooks` directory: where secrets go in Claude Desktop**

The `.mcp.json` file of a Claude Desktop plugin that delivers an MCP server spreads with the plugin. A secret written in it reaches every device that installs the plugin and every host where a user starts an SSH remote session. The plugin's `hooks` directory carries a similar risk: a secret stored there can reach the same devices and hosts. Review both before moving a managed server into a plugin.